`output_format`, the `client.messages.parse` argument for structured outputs in the Anthropic Python SDK, takes a Pydantic model that may mix field kinds. Structured outputs make Claude's JSON follow that model's schema.

```python
from pydantic import BaseModel


class Payload(BaseModel):
    message: str


class APIError(BaseModel):
    code: str
    detail: str


class Metadata(BaseModel):
    request_id: str


class APIResponse(BaseModel):
    status: str
    data: Payload
    errors: list[APIError] | None = None
    metadata: Metadata
```

Here `status` is a plain string, `data` and `metadata` are nested objects, and `errors` is a list of nested objects. Only `errors` has a default value, `None`. The other three fields are declared without defaults.